The proposal-builder skill in Anthropic's Small Business plugin tells Claude never to derive a quantity from a photo unless something of known size is in frame. The skill's stated reason is that estimated square footage from a photo is the single most common way a job goes underwater. Claude is also told to state what each photo contributed and what it left open, as in this example:

```
Photo 3 shows a Carrier 48TC rooftop unit, nameplate legible, visible rust at
the base pan. Age not determinable from the plate. Roof access appears to be
ladder-only — confirm, because a crane changes the number materially.
```